**Naming the target MCP server in a token request**

When a Model Context Protocol (MCP) client requests an access token for a server over HTTP, it identifies that server with a `resource` value. An authorization server can reject the value, and the error might be `invalid_target`. The fix is to register the MCP server's URL exactly as clients send it, including the path and any trailing slash. The specification for these Resource Indicators, which MCP authorization builds on, is RFC 8707.